**How do I get a customer's Claude organization to pay for the API calls my app makes for them?**

*An older integration of ours requests `org:billing_attribution` in Claude Platform OAuth. Should I copy that scope into our new app?*

Use `billing:attribution` instead. In Claude Platform OAuth, currently a beta service, `org:billing_attribution` is deprecated and `billing:attribution` is its replacement.

Requesting `billing:attribution` sets up a connection through which your app can bill a customer's Claude organization for the Claude API requests that the customer directs you to make. Put it in the `scope` parameter of your authorization request, in one of two forms:

```text
billing:attribution
billing:attribution offline_access
```

The first form requests the billing connection by itself. The second adds `offline_access`, which also gives your app a refresh token.